A product manager launched an AI reply feature that people tried and then stopped using. She suspects the wait for each suggestion is driving them away and wants a comparable case.

AppFolio, a real estate software company, met this problem early in its generative AI work. Anthropic's case study says adoption dropped off because of slow response times with AppFolio's initial solution. When testing showed that response latency, the delay before an answer arrives, was affecting user engagement, AppFolio turned to Claude 3 Haiku.

Teddy Ho, Principal Product Manager at AppFolio, credited both the model and AppFolio's own engineering: "When Haiku came out, that actually was a big time saving, paired with some changes on our infrastructure, we really made a big revamp in the experience particularly when it comes to latency. We almost tripled our adoption."